Two leftovers hide in the configuration of a recruiting firm's assistant, which operates a desktop calendar and also streams long drafts through a custom tool. Both need relocating as it upgrades to the computer use toolset `computer_toolset_20260801`.

One is `defer_loading`, set directly on the old computer use entry. On the toolset it moves into `configs`, the object holding per-member settings, and every enabled member gets the same value.

The other is the `fine-grained-tool-streaming-2025-05-14` beta header. A request that sends it along with the toolset returns a 400 error. Its replacement is a field, `eager_input_streaming: true`, placed on each user-defined tool that needs fine-grained streaming, here the drafting tool. Deleting the header and forgetting the field is the quiet mistake: fine-grained streaming turns off and no error is raised.